The same eval for a Claude-driven spreadsheet-cleanup agent passes on one laptop and fails on another. Digging in, the developer finds that the grader picks up a leftover output file on the first machine and also compares dates against the current time.

This grader has escaped its fixture, the controlled setup for a test case, so it measures the environment rather than the agent. The `/claude-api hillclimb` workflow, which improves a Claude app against a fixed eval, has you spot-check the graders your gates depend on before round 1. Confirm two things for each. First, it reads the artifact the agent actually writes. Second, nothing outside the fixture can flip its verdict, including host repo state, pre-seeded files and the wall clock.

Here that means pointing the grader at the agent's own cleaned file and removing its dependence on the clock.